`room_tag` is the resource name that Zoom's granular OAuth scopes use for attaching tags to Zoom Rooms and detaching them. According to the Zoom plugin's scopes reference, `zoom_rooms:update:room_tag:admin` serves both "Assign Tags to a Zoom Room" and "Assign Tags to Zoom Rooms By Location ID". The reverse operation, "Un-assign Tags from a Zoom Room", takes `zoom_rooms:delete:room_tag:admin`.